**Where are the fields of the claude-api skill's eval results defined? My rows are shaped differently, and I figured I'd write an adapter so the lite report can read them.**

The field reference is `shared/evals/report/SCHEMA.md` inside the claude-api skill, and it's the place to look when your eval results land in a different shape. The adapter plan has a catch, though: writing a custom adapter is a feature of the full report viewer (`build-report.mjs`) only. The lite builder (`build-report-lite.mjs`) doesn't offer it. The full viewer isn't extracted with the skill and is usually absent, so check whether it sits next to the lite builder in the skill directory before counting on an adapter.